Trying again later, resending at once, or shutting the destination off: the Claude API picks among these reactions when an observability endpoint (a destination) doesn't accept a delivery of OpenTelemetry spans. A later retry, limited in number, follows a `408`, `429` or `5xx` response. An immediate resend of the same spans without compression follows a `400`, `406`, `415` or `422` answer to a gzip-compressed request. The destination gets disabled when the endpoint's status code is a `3xx` redirect.